While testing a school timetable generator, a developer sees Claude mention a short label for the solver run that appears nowhere in the app's code. They try matching it against stored tool call IDs and find nothing.

The label comes from async tools on the Claude Messages API, where the app answers a slow call with `status: "running"` and sends the outcome in a later `tool_result`. The API adds short text of its own to running results and late results, and that text gives each async call a short reference. The reference is for Claude alone. It isn't the call's `id`, which explains the failed lookup, and the application neither sends it nor parses it. The app goes on pairing results with calls through `tool_use_id`. The reference can surface in Claude's responses or thinking, where users may read it, and it doesn't prove that a result is real.